**One safety document for Claude Fable 5 and Claude Mythos 5**

An engineer runs a log-triage tool for a network operations team on Claude Fable 5 (`claude-fable-5`). His manager asks how the model was tested for safety, and how that compares with Claude Mythos 5, the model offered separately for defensive cybersecurity workflows. He has been hunting for two reports, one per model.

There is a single document to read. Claude Fable 5 and Claude Mythos 5 share one system card, Anthropic's write-up of the safety evaluations and deployment decisions for both models:

`https://www.anthropic.com/claude-fable-5-mythos-5-system-card`

He can send that link to answer both halves of the question. The models also share specifications and pricing, but access differs. Claude Mythos 5 is available only to organizations verified through Anthropic's verification programs, such as the Cyber Verification Program.